veloVI is a deep learning approach to RNA velocity, the estimation of a cell's future state from unspliced and spliced RNA. According to the scvi-tools skill's veloVI reference in Anthropic's bio-research plugin, veloVI addresses limitations of the traditional methods velocyto and scVelo through probabilistic modeling, better uncertainty quantification and integration with the scVI framework. The reference says those older methods assume a steady-state or dynamical model, are sensitive to noise and don't handle batch effects.